**Q: Any constraints on what I call my ERP rules in Tres Finance?**

One constraint is firm: rule names must be unique per integration. For style, the tres-erp-rule-suggestions skill in the TRES Finance plugin tells Claude to follow the organization's existing naming convention if it has one, checking `existing_rules.txt`, the file that lists the rules already in place. Three patterns are common:

- By wallet number: `"21"`, `"56 (VERSE)"`, `"54 - BS"`
- By purpose: `"Swap Clearing"`, `"Gas Fees"`, `"Staking Rewards"`
- By asset: `"ETH Inventory"`, `"BTC Main Ledger"`

Where the organization has no existing convention, the skill says to use descriptive names.